**People keep mentioning "skills" in Claude. What is one, exactly? Some kind of plugin I'd have to program?**

A basic skill needs no programming. In Claude, a skill is a folder that holds a set of written instructions that Claude can follow. The instructions describe how you want a particular job done. What makes a skill useful is when it gets read: Claude opens the full instructions only when a job calls for them. A skill for planning your day, for instance, comes into play when you ask for a daily plan, and its full instructions go unread when you ask about something unrelated.